`com.anthropic.models.messages` is the Java package that holds `ToolTextEditor20250728`, a typed builder for the Claude API's text editor tool. The class corresponds to the tool type `text_editor_20250728`, the Anthropic-defined tool named `str_replace_based_edit_tool` that lets Claude request file views and edits for the application to carry out. Other statically typed SDKs for the Claude API name their equivalent by the same pattern.